The `postgres` service is where leftover databases of self-hosted Claude Managed Agents are dropped on Docker Compose. After a backup test, delete the test database:

```bash
docker compose exec -T postgres sh -c 'psql -U "$POSTGRES_USER" -d postgres -c "DROP DATABASE ${POSTGRES_DB}_restored"'
```

After a restore, the `_upgraded` database is deleted from the old Compose directory:

```bash
docker compose exec -T postgres sh -c 'psql -U "$POSTGRES_USER" -d postgres -c "DROP DATABASE ${POSTGRES_DB}_upgraded"'
```

The second command permanently removes what clients wrote between the backup and the restore. Hold off until you're sure that those records aren't needed.